**Q: My conversation history on the Claude API keeps growing. Is there a way to have it summarized, and what do I send afterward?**

The beta Messages API has an optional `compaction` parameter for this. When it is set on `POST /v1/messages`, the request becomes a compaction request: the conversation in `messages` is summarized, and the response holds only the resulting `compaction` block, with `stop_reason` `"compaction"`. Don't expect a normal reply in that response.

In later requests, send the `compaction` block first in `messages`, in place of the messages that it summarizes. One restriction applies: `compaction` cannot be combined with `context_management`, the parameter that controls how Claude manages context across multiple requests.